**Where a key swap begins**

An online language school has an onboarding bot that invites new tutors to its Claude Enterprise organization. A developer is asked to change the bot's secret and can't decide what to do first.

The bot authenticates with an Admin API key, a credential that manages an organization and can't call Claude. Replacement begins by creating a new key through the ordinary creation steps for the organization type, whether Claude Console or Claude Enterprise.

For Claude Enterprise, someone with the primary owner or organization owner role opens https://claude.ai/admin-settings/api-access, finds **Keys**, clicks **Create key**, names the key, selects scopes, and clicks **Create**. An organization owner can select only Compliance API scopes, while a primary owner can select any. Scopes can't be added afterward. The secret starts with `sk-ant-api01-` and is shown in full only once. Switching the bot over and deleting the old key come after that.